**Which link to give when opening a remote paper**

For a document hosted on bioRxiv, Zenodo, OSF or a similar site, the right address is the direct HTTPS link to the PDF, not the landing page. With arXiv, an `/abs/` URL is enough, because it auto-converts to PDF. A file already on the machine is opened by its path in the working directory. These are the three supported ways to load a document into the PDF Viewer plugin from Anthropic's anthropics/knowledge-work-plugins repository.